The Admin API can manage the people in a Claude Enterprise (claude.ai) organization, in beta for all Claude Enterprise organizations as of July 14, 2026. For members, it can list them, look them up by email address, change a role, and remove them. It also sends and withdraws invites, manages groups and their membership, and reads custom roles.